`ANTHROPIC_API_KEY` on a worker host is a security risk in Claude Managed Agents (beta) self-hosted environments. Two properties combine to create the risk. The key is scoped to the whole organization, and in a self-hosted environment the agent's bash, file and code tools execute on infrastructure you control. Setting the variable on the host that runs the worker exposes the credential to agent tool calls. The worker has its own credential, the environment key in `ANTHROPIC_ENVIRONMENT_KEY`, and calls that need the API key should be made from outside the worker host.